`ShoppingAgent.__init__` and `MerchantAgent.__init__`, found in each role's `runtime-messages-api` `orchestrator.py` in the anthropics/commerce-agents repository, build the static system text and `_tools` once per process. Work that repeats belongs to `stream_turn`: it appends the context message, which holds the per-request material, once per turn, and it calls `build_request_messages`, which places the rolling cache breakpoint, for every model call.